The feature-risk-assessment skill, part of the Product Counsel Plugin in Anthropic's claude-for-legal repository, is a deep dive on one issue for cases when a launch review isn't enough. The plugin's README limits its use: the skill is for the 10% of launches that need depth. Most launches do not need that depth, the README says, and it tells users "don't generate paperwork."